The technical lead at a small agency is planning a project for a coffee roaster who sells on Shopify. His list is mixed: look things up in the docs, check queries and template code, build a storefront, manage the store from the command line, and help the roaster's owner get started. He wonders whether one plugin spans all of it.

Shopify AI Toolkit, Shopify's plugin in the claude.com marketplace, has 18 skills that cover these areas:

- documentation search
- API schema access
- GraphQL and Liquid code validation
- Hydrogen storefronts
- Polaris UI extensions
- store management via CLI (command-line interface)
- onboarding guidance for both developers and merchants

He can match each task to an area on that list. Because the onboarding guidance addresses merchants as well as developers, it applies to the roaster's owner and to his own team.